**Q: How do I find out from Terraform which agent, and which version of it, a Managed Agents deployment runs?**

A: Read the `agent` attribute of the `anthropic_beta_deployment` data source in the Anthropic Terraform provider. This read-only attribute references the agent that the Claude Managed Agents deployment runs, resolved to a concrete version. It contains two fields: `id`, a String, and `version`, a Number. The nested `agent.id` identifies the agent, while the top-level `id` identifies the deployment itself.

```hcl
data "anthropic_beta_deployment" "example" {
  deployment_id = var.deployment_id
}

output "agent_version" {
  value = data.anthropic_beta_deployment.example.agent.version
}
```